A platform lead is four months into moving a dozen services to a new database, and her weekly email can no longer hold everything: five workstreams are moving at different speeds, and people keep asking where things stand. A single update has stopped being the right format for the job.

The project-artifact plugin, found under `plugins/project-artifact` in Anthropic's claude-plugins-official GitHub repository, is built for this case. It generates and publishes a living status page for a project that is too big for one update. Its README names migrations, launches and research efforts as examples, along with anything else that has several workstreams tracked over time. In Claude Code, she can run `/project-artifact`, point it at her project's sources, and receive a published page she can refresh later.